Design-space-explore, a skill in Anthropic's Claude for Manufacturing plugin that generates CAD variants, has Claude show three things before running anything. The first is each parameter and its range. The second is the step or sampling strategy, which may be a fixed step, a set of named values, or a sampling method, along with the reason for it. The third is the resulting variant count, stated as a number. The skill's sample prompt reads: "wall_thickness 3.0 to 5.0mm in 0.5mm steps (5 values) × rib_count 2 to 4 (3 values) = 15 variants. Confirm before I generate?"